Priya, a backend developer, keeps hitting the usage limit on her claude.ai subscription while working in Claude Code. Her company runs an LLM gateway, a service that sits between Claude Code and the model provider and forwards requests. She has been issued a credential for it and wonders whether using it would still eat into her personal allowance.

It would not. While a gateway credential variable or an `apiKeyHelper` is active in Claude Code, each request carries that credential instead of her claude.ai subscription login. Because the subscription isn't the credential on those requests, its usage limits don't apply to them.

Priya needs two things configured: `ANTHROPIC_BASE_URL`, which points Claude Code at the gateway, and the gateway credential or `apiKeyHelper`. The URL alone is not enough. With no gateway credential and no company sign-in, her saved claude.ai login stays active and its limits still count.